Midway through a security incident, a developer at a museum ticketing vendor compares her screen with the incident steps and finds no match. The steps branch on a banner or a **Beta token**, but the page for the compromised MCP tunnel in Claude Enterprise shows only a **Tunnel token**.

A tunnel's page looks like this when the organization doesn't have access to MCP tunnels: the **Tunnel token** appears in place of a banner or **Beta token**. The branch to follow depends on what the page allows with that token:

- If its value can be shown, use the steps for "This is a beta tunnel."
- If it can only be rotated, use the steps for a **Beta token**.

Her token offers rotation alone, so at each branch of the compromise response she takes the **Beta token** path.